**What format is an MCP Registry entry in? What's in it?**

The MCP Registry (in preview) keeps each MCP server's metadata in a standardized format called `server.json`. An entry covers four kinds of information:

1. **Unique name:** the server's identifier, for example `io.github.user/server-name`.
2. **Location:** where the server can be found, such as an npm package name or a remote server URL.
3. **Execution instructions:** details like command-line args and env vars.
4. **Other discovery data:** for example a description and the server's capabilities.

The JSON schema for the format lives in the modelcontextprotocol/registry GitHub repository.